A site reliability engineer reviews the actions that an operations agent proposes. When she rejects a restart during business hours, she would like the refusal to carry her reason rather than a bare no.

In Managed Agents (beta) on the Claude API, a `user.tool_confirmation` event allows or denies a tool execution request, and its optional `deny_message` provides context for a denial. The message can be up to 10,000 characters. She sends it through `POST /v1/sessions/{session_id}/events`:

```json
{
  "events": [
    {
      "type": "user.tool_confirmation",
      "result": "deny",
      "tool_use_id": "<id of the tool-use event>",
      "deny_message": "No restarts before 6 pm. Propose an evening slot."
    }
  ]
}
```

One restriction shapes her form: `deny_message` is only allowed when `result` is `"deny"`. Her approval path, which sends `"allow"`, leaves the comment text out of the event.